Hannah rewrote the instructions that her publishing house distributes for drafting book blurbs with Claude. Most editors see the new wording, but three still have older text. Separately, she took out an outdated "Catalog 2025" entry, and people still have it.

Both results are how `managedProjects` works in Claude Desktop on third-party platforms (3P), version 20.10192.0 or later. The key adds administrator-prepared projects, and each user gets their own copy on the device.

When Hannah changes an entry, the change reaches only the copies whose name, description, and instructions the user hasn't changed. An editor who renamed the project or adjusted its wording keeps their version. When she removes an entry, users keep their copy.

To put the new blurb instructions in front of all editors, she can add an entry with a new `id`, which makes a new project for everyone.